"How do I see what it would remove before it removes anything?" asks a help-desk technician who is new to the Mac scripts in Anthropic's claude-for-msft-365-install plugin.

The script in question, `clear-addin-cache.sh`, has three modes, chosen by its arguments. With no arguments it lists. With `--id <GUID>`, where the GUID is the add-in's ID, it does a dry run. Only when `--apply` is added to `--id <GUID>` does it perform the destructive operation.

The plugin's `verify` skill shows all three, run against a sandbox directory `$S` that stands in for the home folder so that real Office data is not touched:

```bash
HOME=$S ./scripts/clear-addin-cache.sh                      # list
HOME=$S ./scripts/clear-addin-cache.sh --id <GUID>          # dry-run
HOME=$S ./scripts/clear-addin-cache.sh --id <GUID> --apply  # destructive
```

The second line answers the technician's question: it is the dry run for one ID.